# Lesson: live events and fetched events in Claude Managed Agents

The TypeScript SDK gives a Claude Managed Agents client two ways to see what happens in a session. Both sit under `client.beta.sessions.events`.

The first is a live stream, delivered as server-sent events. Order matters for a basic streaming client that serves custom tools, meaning tools it executes itself. The stream is opened first, and the `user.message` follows once it is open:

```typescript
const stream = await client.beta.sessions.events.stream(session.id);
await client.beta.sessions.events.send(session.id, {
  events: [{ type: "user.message", content: [{ type: "text", text: "Run the tests." }] }],
});
```

The second is an on-demand fetch. A call to `list` returns an object whose `data` property holds the events, with no stream involved:

```typescript
const events = await client.beta.sessions.events.list(session.id);
for (const event of events.data) {
  console.log(`${event.type}: ${event.id}`);
}
```

A stream can fail, or it can end without an error before the turn is over. The basic custom-tool loop, one `for await` over the stream with a `switch` on event type, makes no provision for that. It has no handling for dropped streams or restarts, and an error in a tool or a failed `events.send` halts it.

The reference custom tool loop covers each of those failures. It keeps call state from the session's own events, which lets it reconnect or restart, and it retries failed sends. Its startup order is different: the `user.message` is sent before that loop starts, and the loop begins by reading the history. It requires `@anthropic-ai/sdk` 1.19.0 or later.